**Passing a page on to people outside the channel**

Sam, a product manager, had Claude build a launch timeline in the product team's Slack channel. The sales director isn't in that channel, and Sam has been sending her screenshots.

The timeline is a Claude Tag artifact, a web page hosted on claude.ai that anyone with access to its source Slack channel can open. Channel members with a Claude account in the organization can share the page further:

- **With other people in the organization**, such as the sales director.
- **With the whole organization**, unless an Owner turns off the **Organization-wide sharing** toggle in **Organization settings > Artifacts**.

Owners should know the toggle's limit. Turning it off doesn't stop a channel member from sharing the page with another channel that they and Claude are both in, public channels included. Sam has a Claude account in the organization, so he shares the page with the director directly.